**First step in verifying a Claude Code release**

Before a release signature can be checked, `gpg` needs Anthropic's public key, and you need to confirm it is the right one. Work in a POSIX shell that has `curl` and `gpg`; Windows users do the key import, manifest download and signature check in WSL or Git Bash. After importing, `gpg --fingerprint security@anthropic.com` should show `31DD DE24 DDFA B679 F42D 7BD2 BAA9 29FF 1A7E CACE`. The key to import is the Claude Code release signing key, `claude-code.asc`:

```bash
curl -fsSL https://downloads.claude.ai/keys/claude-code.asc | gpg --import
```